Web domain restrictions control which sites Claude's `web_search` and `web_fetch` tools can reach. Claude Platform offers the feature in two APIs, and its status differs between them. In the Messages API, the status is Available. In Managed Agents, the status is Beta. Both APIs express a restriction through the same two fields: `allowed_domains`, which names the only hosts a tool can reach, and `blocked_domains`, which names hosts a tool can never reach.